**`connector_request_blocks`: what's in it?**

It holds the connectors that your organization has blocked from requests. The Connectors API, part of the Admin API, exposes it at two paths:

```http
GET /v1/organizations/connector_request_blocks
GET /v1/organizations/connector_request_blocks/{directory_connector_id}
```

Fill the path parameter with the block's `directory_connector.id`. A Compliance Access Key with `read:compliance_org_data` can read both paths while the Compliance API is on, but it can't set or remove a block. Include `anthropic-beta: ce-connectors-2026-09-16` on each request, since the endpoints return 404 Not Found without it. This API is in beta for Claude Enterprise organizations, and organizations with HIPAA readiness enabled don't have it.